# Questions and answers: is Claude Code really using my gateway?

These answers apply to developers who run Claude Code through an LLM gateway, a proxy operated by their organization, and who set the gateway variables in a shell.

**How do I check from inside a session?**
Open `claude` in the shell where you exported the variables, since that is how it inherits them. Send a message and then run `/status`, which opens on the **Status** tab.

**Which line shows where requests go?**
`Anthropic base URL`. Seeing your gateway's address there confirms that requests are routed to it.

**That line is missing. What happened?**
The base URL variable, `ANTHROPIC_BASE_URL`, did not reach the session.

**How can I tell the gateway credential from my claude.ai login?**
Look for an `Auth token` or `API key` line that names the variable you set, either `ANTHROPIC_AUTH_TOKEN` or `ANTHROPIC_API_KEY`. Its presence means the gateway credential is in use rather than a saved claude.ai login.

**Claude Code warned about an auth conflict at startup. What now?**
The warning names two credential sources. Decide which one you want, carry out the step that the warning gives for it, and use `/status` to confirm the active source.

**Can I just remove the saved login?**
Yes, `/logout` clears it.

**Why must I approve my gateway key a second time?**
Logging out with `/logout` removes an API key's approval as well as the saved login. A gateway key held in `ANTHROPIC_API_KEY` therefore needs approving again after each `/logout`.